**Will turning thinking off get `tool_choice` type `any` working on Claude Sonnet 5.5? It keeps coming back with a 400.**

It won't. Claude Sonnet 5.5 rejects forced tool use (`tool_choice` type `any` or `tool`) with a 400 error regardless of thinking settings. The full list of models that do this:

- Claude Fable 5.2 and Claude Fable 5.1
- Claude Mythos 5.2 and Claude Mythos 5.1
- Claude Opus 5.6 and Claude Opus 5.5
- Claude Sonnet 5.6 and Claude Sonnet 5.5

Other models accept forced tool use. On these eight, use an alternative in the Claude API: leave `tool_choice` at `auto`, which works on every model, and ask for the tool in a `user` message. Claude might still answer without calling it, so check the response for a `tool_use` block.